**Cost memo: failed long replies can still be billed**

*To:* the team that pays for model usage
*Re:* self-hosted Claude Managed Agents behind a model gateway

A turn that fails may still cost money. On a server whose replies stream, a model gateway that buffers holds the reply instead of forwarding it as it arrives. The server has a limit for this, `limits.stream_idle_timeout`, with a default of 5 minutes. After a reply has been held longer than that, the server retries, and the retries continue until the turn fails. Any of those attempts might be billed, so one long reply that never arrives could be paid for more than once.

**Recommended fix:** turn buffering off in the gateway. Streaming stays on.

**Fallback:** where buffering can't be disabled, turn streaming off on the server. This brings a second limit into play, `limits.model_call_timeout`, which defaults to 20 minutes. Without streaming, the read timeouts of the gateway and of its proxies should be raised to match it. Turning streaming off also requires the `gateway` provider, where `inference.gateway.streaming` is set to `false`. Before switching from another provider, remove settings that `gateway` doesn't accept, or the server won't start.

**Keeping the limits straight:**
- `limits.stream_idle_timeout` (5 minutes by default) matters when replies stream and the gateway buffers.
- `limits.model_call_timeout` (20 minutes by default) is the target for read timeouts when replies don't stream.

The sign to watch for is short replies succeeding while long ones fail.